A failing call to a Model Context Protocol (MCP) tool in a Claude Code plugin can be investigated with three questions and a look at the logs. Is the authentication valid? Do the parameters fit the tool schema? Has every required parameter been supplied? Beyond those, the logs produced by `claude --debug` are worth reading. These four checks make up the "Tool Calls Failing" checklist in tool-usage.md, a reference file belonging to the mcp-integration skill of the plugin-dev toolkit in the anthropics/claude-plugins-official repository.